**Troubleshooting: a follow-up request with Claude API server tools fails or loses work**

Server tools, such as web search, web fetch and code execution, are run by Anthropic. A turn that uses them can be left unfinished, either with `stop_reason: "pause_turn"` (the server-side loop paused) or with `"tool_use"` (a client tool in your code has to run first). The symptoms below appear on the request that tries to resume.

**A validation error follows `pause_turn`.** Compare the `tools` of the two requests. The paused turn may have stopped on a `server_tool_use` block that was never executed, and the API rejects a continuation that lacks that tool. Send the original tool list again.

**A 400 message ends with ``but no `web_fetch` tool was provided``.** Here Claude called a server tool and a client tool together, and the resume request stopped defining the server tool that was waiting. Restore the same `tools` array. The user message should consist solely of `tool_result` blocks, one per client `tool_use` block.

**Files created earlier in the turn are gone.** The paused response included a `container`, as responses from the code execution tool do, and its ID was not returned. The continuation therefore started in a new container. Pass the ID back.

**After a second pause, earlier work is missing or a 400 appears.** The client probably kept only the latest paused response. Continuations contain new content alone, so `messages` needs every paused response, oldest first.

**A 400 appears with Resumable Messages enabled.** Under this beta feature, a `pause_turn` response is continued using its resumption token. A continuation that turns the feature on but carries no token can fail with a 400.